**Q: I just started in operations at a fund, and a lot of my day is chasing breaks and clearing inboxes. Does Anthropic's investment firm guide say anything about that work?**

It names both tasks. Operations is a middle-office seat in Anthropic's guide "The AI investment firm", and the guide has Claude take on break investigation, inboxes and statement checks there. The part that stays with the team is deciding which breaks matter. That line between investigating a break and judging its importance reflects the chapter "The new operating model", in which Anthropic says Claude can take on routine work while people focus on work that requires judgment.